An eighth-grade earth science teacher has students who love to debate and who ask what comes next in the course. He wonders how to turn that into advanced work instead of a list of next year's vocabulary.

Three above-level extension types in the science reference of the `k12-lesson-differentiation` skill, from Anthropic's anthropics/k12-teacher-skills repository, fit his class. A forward PE preview introduces the next NGSS Performance Expectation in the DCI (disciplinary core idea) progression, and it must be a conceptual element, not just vocabulary. Scientific argumentation has students evaluate a competing explanation, find evidence to challenge their own claim, or write a rebuttal. The societal/ethical dimension, for grades 6–12, asks how the phenomenon connects to a real-world problem or decision. Eighth grade falls inside that range. Under rule R7, any one of these qualifies as a real extension.